**Workflows in Managed Agents and the prompt event on each run thread**

A workflow in Claude Managed Agents (beta) is a program that the primary thread's agent writes and the server runs. Each thread of the run receives a prompt that the workflow wrote, as its first `agent.thread_message_received` event. On that event, `from_session_thread_id` holds the primary thread's ID, while the API leaves `from_agent_name` unset. The prompt's text carries no guarantee from the API, so clients should not parse it.